During code review of a neighborhood tool-lending app, someone points out that the Python login handler reads the JSON reply and redirects the visitor whatever status came back. The handler signs people in with Claude (beta) through a pushed authorization request, which posts the sign-in values from the server to `https://auth.claude.com/v1/oauth/par` in exchange for a `request_uri`.

When that request returns an error, the back end must not redirect the browser. The fix is to call `raise_for_status()` on the `httpx.post` result before touching the body:

```python
response = httpx.post("https://auth.claude.com/v1/oauth/par", json=values)
response.raise_for_status()  # on an error, do not redirect the browser
request_uri = response.json()["request_uri"]
```

Here `values` is the dictionary of sign-in fields, such as `client_id`, `state` and `code_challenge`. Only after a successful reply, HTTP 201, does the handler go on to build the redirect.